An instruction that Claude reads once, that stays in the history, and that stops using input tokens after its turn is available in the Claude Messages API as a beta. Put the instruction in a message with `role: "system"` inside the `messages` array, give it `"clear_at": "next_user_message"`, and send the beta header `mid-conversation-system-clear-at-2026-08-21`. A message configured this way is called a turn-scoped system message.